Someone who wants to manage Ultipa Cloud instances from Claude, or to run GQL graph queries, algorithms, backups and metrics there, can use a plugin offered for that job in the Claude marketplace. The listing is named Ultipa, it carries an "Add to Claude" link, and its address is claude.com/marketplace/plugins/ultipa.